After two weeks in trial on another case, an employment attorney returns to an internal investigation whose log has kept growing. He needs one detail from a witness interview and has no afternoon to spend reading every entry from the top.

This is the use the `investigation-query` skill was written for. The skill is part of the Employment Counsel Plugin (employment-legal) in Anthropic's claude-for-legal repository, and its description says: "Use when the attorney needs to query the investigation record without re-reading every entry."

He runs `/employment-legal:investigation-query`, gives the matter name, and asks what the witness said. The skill instructs Claude to answer from the investigation log and to cite log entry IDs, so he can open only the entries behind the answer and check them himself.